**Coming from Python, where messages are dicts. How do I build, send and read a Claude message on Bedrock in Rust?**

The Anthropic Rust SDK uses a builder and typed values from `anthropic::types::messages`. `MessageParam::user` makes a user turn, `MessageCreateParams::builder()` assembles the request, `client.messages().create(params).await?` sends it to Amazon Bedrock, and `message.text()` returns the reply text.

```rust
use anthropic::{
    platforms::bedrock,
    types::messages::{MessageCreateParams, MessageParam},
};

#[tokio::main]
async fn main() -> anthropic::Result<()> {
    let client = bedrock::ClientBuilder::from_env()
        .region("us-west-2")
        .default_header("anthropic-version", "bedrock-2023-05-31")
        .build()?;

    let model = "global.anthropic.claude-opus-4-6-v1";
    let params = MessageCreateParams::builder()
        .model(model)
        .max_tokens(256)
        .messages([MessageParam::user("Hello, world")])
        .build();
    let message = client.messages().create(params).await?;
    println!("{}", message.text());
    Ok(())
}
```

The `default_header` line is required for models numbered 4.6 or lower, which includes the Claude Opus 4.6 model called here.